Federal agency employees and contractors who want to use Claude models on Google Cloud's Vertex AI reach them through a service built with government workloads in mind, one that adds enhanced security and compliance controls. According to Anthropic's announcement of April 2, 2025, that service is Google Cloud's Assured Workloads.